**Handoff memo: what the Claude administrator and the AWS administrator exchange for CMEK**

To: the engineer who manages our AWS account
From: the Organization Admin on Claude Platform

We are setting up a customer-managed encryption key (CMEK), meaning a key in our own AWS KMS that Anthropic is given access to and that Claude then uses. The work splits between us, and two values change hands.

My side comes first. CMEK has to be turned on for our organization, the Compliance API has to be on, and Anthropic has to have approved us for Access Transparency. The setup in Claude needs an Organization Admin on Claude Platform, which is my role. On Claude Enterprise it would need an Owner or Primary Owner.

The value I send you is our Anthropic organization ID, which goes into the key policy. It is the bare UUID, so drop the `org_` prefix if you see one. I copy it from the Organization page in the Claude Console (platform.claude.com/settings/organization). In claude.ai it is on the **Organization and access** page under **Organization settings**.

Please confirm two things on your side: that you hold `kms:CreateKey` and `kms:PutKeyPolicy`, and that any IP restriction on AWS KMS access lets Anthropic's outbound IP addresses through.

If you use the Create key wizard in the AWS KMS console, select no key administrators and no key users, and add nothing under **Other AWS accounts**. The CMEK key policy, which you paste over the entire policy at the **Edit key policy** step, already gives our account full admin control and grants the access that is needed.

The value you send back is the key ARN. Open the new key under **Customer managed keys** and copy it, because I need it to add the key in Claude.